Karim develops on a Windows laptop but keeps his projects in the Linux environment that runs inside it. He wanted Claude to look up tickets through the team's tracker integration while coding there, and he assumed he'd have to install the integration again on the Linux side.

That isn't needed. Claude Desktop v7.37095.0 (2026-11-24) added connectors, a person's own MCP (Model Context Protocol) servers and some of the app's own tools to Code sessions in WSL for third-party (3P) deployments. The connectors, servers and tools run on Windows, not in the WSL distribution. They follow the same MCP settings and tool policy as in a local session.

Karim keeps his tracker's MCP server set up on Windows and opens a Code session in WSL. Only some of the app's own tools were added to these sessions.